The Claude Enterprise Analytics API gives Claude Enterprise organizations endpoints for engagement, adoption, and cost data. It reports organization-wide across Claude products such as chat, projects, and Claude Code. Coverage includes user activity, active-user summaries, and project, skill, and connector usage, along with cost and usage reports. Calls use an Analytics API key, which is an Enterprise Admin API key with the `read:analytics` scope. The primary owner creates it on the API settings page in claude.ai.